A furniture-assembly booking company wants its checker to derive evidence locally that Access Transparency events are in Anthropic's log, working from raw hashes. The developer assumed she would need to design a bulk export.

The Access Transparency transparency log, in beta on the Compliance API, already serves that raw material as hash tiles, which are blocks of the log's Merkle tree hashes:

```
GET /v1/compliance/transparency_log/tile/{level}/{index}
```

The response is `application/octet-stream` and consists of 32-byte SHA-256 hashes concatenated together, so cutting the body every 32 bytes yields the individual hashes. The layout follows C2SP tlog-tiles, an open specification for serving such logs. Hash tiles are the unit from which tlog-tiles clients compute proofs themselves, which is the job her checker needs done. She authenticates with the same key and scope that she uses for the Activity Feed.